**Customer-managed key in EFS setup**

The customer-managed key, your own encryption key for a workspace, is the single optional item when you set up Enterprise Frontier Safeguards (EFS, beta) on Claude Platform on AWS. Attaching it has three consequences. The attachment is permanent. It can permanently turn on Access Transparency, which records Anthropic personnel access to covered data. It also turns off some features.